A site reliability engineer at a university lab is planning an unattended provisioning job. It will act as a machine identity, and its token will carry the `org:admin` scope, so she assumes the job can do every administrative task. The scope alone does not settle that. For Claude API service accounts, which are named non-human identities targeted by workload identity federation rules, a token with `org:admin` scope can do only what the service account's roles allow.

So she checks the role as well as the scope. The beta endpoint `POST /v1/organizations/service_accounts` sets it through `organization_role`, which is `developer` unless `admin` is requested. An account created with just `{"name": "lab-provisioner"}` is a `developer`, and its token is limited to what its roles permit. Creating an `admin`-role account may require a user OAuth token or a Console session.